Usage in Claude for Government is a measure of work and is not a count of messages. Every message a user sends to Claude draws down the allowance by an amount proportional to how much work the answer takes. At the low end, a short question asked in a new conversation consumes very little. A long conversation consumes more, and so does a request that produces a lot of output.